**Recording a recommendation and its rationale with the Wealthbox plugin**

An advisor using Wealthbox CRM may want one complete record showing a client's context, what was recommended, which risk was targeted, the rationale supporting the recommendation and the work that resulted. In the Wealthbox plugin for Claude, such a record is built by combining interaction evidence with current financial data. The skill that does this is named `document-recommendation-suitability`.